"Grant verification access" is a step in linking a cloud account to your Anthropic organization, so that your approved programs can apply where you use Claude. When you complete it, Anthropic gets read access to your cloud. That access differs by cloud, so it isn't the same for an AWS account, a Google Cloud project, and an Azure subscription. You can remove the access later.